Detecting vulnerable customers and preventing unauthorized financial advice are examples of the regulatory requirements that apply to customer support in financial services. A deep understanding of such requirements let one Claude customer put appropriate guardrails in place from the beginning. According to Anthropic's case study, that company, Gradient Labs, focused specifically on the financial sector rather than offering a generic solution.